**Q: Am I right that the `tools` line can be left out when I write an agent file from plugin-dev's generation template? And what else goes at the top besides name and description?**

You're right: the AI-Assisted Agent Generation Template in the plugin-dev plugin for Claude Code marks `tools` as optional. When included, it is an array that restricts which tools the agent has, such as `["Read", "Write", "Grep"]`. The frontmatter, the block between `---` lines at the top of the agent file, also sets `model: inherit` and a `color`, which you choose from blue, cyan, green, yellow, magenta or red.

```markdown
model: inherit
color: [choose: blue/cyan/green/yellow/magenta/red]
tools: ["Read", "Write", "Grep"]  # Optional: restrict tools
```